# Comparison: Where the Long-Horizon Coding Agent Demo Keeps Its State

Anthropic's archived `riv2025-long-horizon-coding-agent-demo`, built for AWS re:Invent 2025 and no longer maintained, records the progress of its app-building agent in five places.

| Location | Kind | What it records |
|---|---|---|
| `agent_state.json` | File | The agent's state |
| `tests.json` | File in the generated app's root | Which tests pass or fail |
| `agent-runtime` | Git branch | Generated code |
| `/claude-code/session-id` | AWS SSM parameter | The session |
| `/claude-code/infra/deploy-state` | AWS SSM parameter | Deployed infrastructure |

The two files are changed in different ways. For `agent_state.json`, the functions `read_agent_state()` and `write_agent_state()` in `claude_code.py` manage transitions among `continuous`, `run_once`, `run_cleanup`, `pause` and `terminated`. The agent maintains `tests.json` under tight limits: bash commands cannot modify it, and the Edit tool may do so only after the agent has Read a screenshot file, or a `-result.txt` file for backend tests. That check is `_validate_test_result_modification()` in `src/security.py`.

The branch receives work after the agent clones `main` and checks out `agent-runtime`. A post-commit hook pushes each commit, which triggers `deploy-preview.yml` and updates CloudFront. The command `make reset` wipes the branch.

Of the two parameters, the first tracks a session: a single agent run that builds one issue, has a 33-character ID and lasts up to 8 hours. Each session is a separate invocation of the AgentCore Runtime, the AWS-managed environment that holds the Docker image and environment variables and whose ID is set as `AGENT_RUNTIME_ID` in `Makefile.local`. The second parameter is a JSON blob that `deploy-infrastructure.yml` writes after CDK deploys succeed. The agent polls its contents (`ApiUrl`, `FrontendBucketName`, `DistributionId` and `status`) to learn when infrastructure is ready.